# Self-check: four exercises on creating Managed Agents sessions

These exercises concern Claude Managed Agents (beta). A session is a running instance of an agent in an environment, and `initial_events` is the optional list of events supplied when the session is created.

**Exercise 1.** Four create requests fail. One body is 40 MB, one list holds two `user.define_outcome` events, one outcome event has no `rubric`, and one list spreads 120 file-sourced `document` blocks over several messages. Give each status.

*Answer.* The 40 MB body returns 413, because the ceiling is 32 MB. The other three return 400. The limit of 100 file-sourced documents applies to the whole list, so dividing them among messages does not help.

**Exercise 2.** Do different acceptance conditions apply to `user.define_outcome` at creation than on an existing session?

*Answer.* No. The event is accepted in `initial_events` under the same conditions as when it is sent to an existing session.

**Exercise 3.** A successful create response shows no trace of the seeded message. How do you confirm it in Python?

*Answer.* Seeded events are never echoed there, so read the event list:

```python
for event in client.beta.sessions.events.list(seeded_session.id):
    if event.type == "user.message":
        for block in event.content:
            if block.type == "text":
                print(f"Seeded event: {block.text}")
```

**Exercise 4.** Name the models that sessions support.

*Answer.* There are twenty: `claude-haiku-4-5-20251001`, `claude-opus-4-5-20251101`, `claude-opus-4-6`, `claude-sonnet-4-6`, `claude-opus-4-7`, `claude-opus-4-8`, `claude-mythos-preview`, `claude-fable-5`, `claude-mythos-5`, `claude-opus-5`, `claude-sonnet-5`, `claude-fable-5-1`, `claude-mythos-5-1`, `claude-fable-5-2`, `claude-mythos-5-2`, `claude-haiku-5-5`, `claude-opus-5-5`, `claude-sonnet-5-5`, `claude-opus-5-6` and `claude-sonnet-5-6`.